Sofia runs Claude Code with an API key left over from a side project. Coding works fine, but when she asks for a shareable web page of her bug investigation timeline, Claude can't publish it.

The cause is how she authenticates. Publishing a Claude Code artifact, the live page Claude Code places at a private claude.ai URL, requires a session backed by a claude.ai account. Sessions using an API key, a gateway token, or a cloud-provider credential cannot publish artifacts.

In the CLI or the desktop app, she signs in to her claude.ai account with this command:

```text
/login
```

The account also needs a Pro, Max, Ultra, Team, or Enterprise plan. Claude Tag sessions are the exception to the sign-in step, since they need none.